A bridge-design tool lets an agent launch stress simulations that take a long time. During one of them the conversation shows no activity but still reports `running`, and the developer figures this quiet stretch is a harmless moment to stop the agent and add a tool.

It isn't harmless. In Claude Managed Agents (beta), a session with async tools can stay `running` while the agent does nothing except wait. Updating the agent configuration requires an `idle` session, and the way to get there from `running` is a `user.interrupt` event. Interrupting in this state ends the work that the agent is waiting for, in this case the simulation.

If the result matters, the developer holds the `agent.tools` update until the session becomes `idle` without an interrupt, with no workflow run open. Interrupting makes sense only when losing the pending work is acceptable.